The clinical trial protocol template in Anthropic's anthropics/healthcare repository addresses changing and recurring adverse events (AEs) in the customizable example text of section 8.3.4. Changes in the severity of an AE are documented so that the duration of the event at each level of severity can be assessed. For AEs characterized as intermittent, the text requires the onset and duration of each episode to be documented.